A warehouse shift-alert service has just obtained a fresh Slack access token and a new refresh token for one of its managers. The developer's workaround so far has been to build a whole new store of credentials each time this happens. Claude Managed Agents (beta) lets him rotate the existing credential instead. A vault holds credentials for MCP servers, and the PHP SDK's `credentials->update` method changes one of them:

```php
$client->beta->vaults->credentials->update(
    $credential->id,
    vaultID: $vault->id,
    auth: [
        'type' => 'mcp_oauth',
        'access_token' => 'xoxp-new-...',
        'expires_at' => '2026-05-15T00:00:00Z',
        'refresh' => ['refresh_token' => 'xoxe-1-new-...'],
    ],
);
```

The credential ID comes first as a positional argument, and the vault is named with `vaultID`. Inside `auth`, the `type` is repeated as `mcp_oauth` next to the new access token, the new expiry and the new refresh token, which sits under `refresh`.